**What does the plan-payroll skill actually do when I run it?**

The plan-payroll skill, part of Anthropic's Small Business plugin in the anthropics/knowledge-work-plugins GitHub repository, runs three other skills in order. First, cash-flow-snapshot forecasts cash across the payroll window so you know whether payroll is covered. Second, invoice-chase ranks your overdue invoices and drafts reminders to close any gap. Third, payroll-prep assembles timesheets, flags every anomaly and stages the run. The skill describes this as a payroll-confidence chain. It stops short of the last action: the chain never presses the payroll button, and submitting payroll is left to you as the owner.